# Troubleshooting refusals in the Python SDK's browser toolset

These entries apply to `browser_toolset_20260801` in the Anthropic Python SDK, used through `client.beta.messages`. The toolset runs your `url_policy` on `navigate` and your `file_policy` on `file_upload` before a call reaches the browser driver. `BetaLocalFilePolicy`, from `anthropic.tools.browser`, is the shipped file policy.

**Every path upload is refused although `upload_roots` is set.** Check that each root directory exists. The roots have to be created first, because a missing root grants nothing.

**One particular file is refused.** Confirm that the file exists, which is a requirement for upload. If the path involves a symlink below a root, the link must be relative, and it must stay in that same root.

**The file is in the browser's container, but the policy disagrees.** `BetaLocalFilePolicy` looks at the filesystem of the machine running the SDK, not at the container. Mount each upload root at an identical path on both sides, for example `/task/uploads` in each.

**Downloads do not land in `download_dir`.** That parameter never relocates downloads. Where files are saved is decided by pointing the driver itself at a directory.

**The model cannot see download paths.** The job of `download_dir` is to bound which paths the model may see, and it does so only with `expose_download_paths=True`.

**Navigating to `localhost:3000` is blocked.** The SDK's example URL policy, `example_policy`, detects a scheme with this line:

```py
with_scheme = url if re.match(r"[a-z][a-z0-9+.-]*:", url, re.I) else f"https://{url}"
```

The pattern matches `localhost:`, so the bare address is read as having a scheme that is neither `http` nor `https`, and it is refused. This is a limit of the example. A production policy needs browser-accurate parsing and must account for the many spellings that a single host or IP address has.